**Q: I use the MCP Inspector from the terminal. Can I try my server as modern just once without editing my config?**

Yes. The MCP Inspector's CLI and TUI normally read a server's protocol era from the `protocolEra` field in the catalog or config file. The protocol era says whether the server is treated as legacy (before the 2026-07-28 MCP revision) or modern (as of that revision). Both tools accept a `--protocol-era <legacy|auto|modern>` flag that overrides the file's value, so add this to your command:

```bash
--protocol-era modern
```

The override lasts for that single run. The next run without the flag goes back to whatever `protocolEra` the file holds, so edit the file if you want a lasting change.